Forty pages of guidance sit in a shared folder at a wedding-planning startup, covering every edge case its developer could picture Claude hitting when it builds vendor timelines. Nobody has checked which of those cases Claude actually gets wrong.

The guidance is headed for an Agent Skill, a `SKILL.md` file of instructions that Claude reads when the Skill becomes relevant. For Agent Skills, the recommended order is the reverse of what the developer did: evaluations come before extensive documentation. An evaluation is a test scenario with a description of what success looks like. Building evaluations first ties the Skill to real problems, not imagined ones, and avoids work on requirements that might never materialize.

The developer should set the forty pages aside, run Claude on real timeline requests without a Skill, record the failures, and create evaluations for them before writing at length.